**The `claudecode/` directory**

`claudecode/` is the directory that the README of anthropics/claude-code-security-review presents as the architecture of its security review GitHub Action. It contains the main audit script, prompt templates, false positive filtering logic with its Claude API client, JSON parsing utilities, Python dependencies, test suites, and eval tooling for testing Claude Code (CC) on arbitrary PRs.

```
claudecode/
├── github_action_audit.py  # Main audit script for GitHub Actions
├── prompts.py              # Security audit prompt templates
├── findings_filter.py      # False positive filtering logic
├── claude_api_client.py    # Claude API client for false positive filtering
├── json_parser.py          # Robust JSON parsing utilities
├── requirements.txt        # Python dependencies
├── test_*.py               # Test suites
└── evals/                  # Eval tooling to test CC on arbitrary PRs
```